**`pil_to_base64()` and transparent images**

`pil_to_base64(image, format="PNG")` is the Python helper in the Claude Cookbook zoom tool that turns a Pillow image into a base64 string for the Claude API. When the image's mode is not RGB, the helper converts it to RGBA and pastes it onto a white background, using the alpha channel as the mask. It avoids a bare `.convert("RGB")`, which would flatten a transparent background, common in web charts, to black.

```python
if image.mode != "RGB":
    rgba = image.convert("RGBA")
    background = PILImage.new("RGB", rgba.size, "white")
    background.paste(rgba, mask=rgba.getchannel("A"))
    image = background
```